A build engineer's nightly script runs Claude Code in non-interactive mode with text output. The log shows a complaint about a pre-approved git command, pointing to a file named like `claude-settings-<hash>.json` that he can't find on disk.

This is the warning for a `Bash` allow rule with a wildcard before the rest of the command. In that mode Claude Code prints it in full on stderr, with the rule's source in parentheses. It begins like this:

```text
Permission allow rule (.claude/settings.json): Bash(git -C * status *) has a wildcard before the rest of the command
```

The parentheses hold a settings file path or the `--allowed-tools` flag itself. A `claude-settings-<hash>.json` path that doesn't exist stands for an inline `--settings` value, so he fixes the JSON that his script passes to that flag.